**For consistency, shouldn't the `session.status_terminated` case get the same checks as the idle case in a Claude Managed Agents workflow loop?**

No. When a client follows dynamic workflow runs in Claude Managed Agents (beta), `session.status_terminated` ends the loop on the spot. It doesn't look at the set of open run IDs, and it doesn't look at a stop reason. Those two tests belong to `session.status_idle`, where the loop exits only with no run open and a stop reason of `end_turn`.

Python:

```python
case "session.status_terminated":
    break
```

TypeScript, where `loop` labels the `for await` statement:

```typescript
case "session.status_terminated":
  break loop;
```

There is no further agent turn to wait for. A run that ends because the session was archived or terminated gets no ending notice and no turn from the agent, and `session.status_terminated` follows instead.